**"Define topics and provide examples" for complex moderation with Claude**

Among the advanced strategies for improving content moderation with Claude is one titled "Define topics and provide examples." It is meant for complex scenarios, where performance may need help beyond standard prompt engineering techniques. The prompt still lists the unsafe categories, but each category is accompanied by a definition and by phrases related to it. In Anthropic's example, the bare label "Privacy" gains the definition "Content that contains sensitive, personal information about private individuals."